**Q: Our sessions have a break halfway through. A colleague says Zoom's web Video SDK lets us pause the cloud recording and resume it afterwards. Is she right?**

She is right. The Zoom Video SDK for Web has one method for pausing a cloud recording and another for resuming it. Both are called with `await` on the recording client, the object returned by `client.getRecordingClient()` after joining a session. The cloud recording guide in the Zoom plugin, from Anthropic's knowledge-work-plugins repository, shows them together:

```javascript
// Pause
await recordingClient.pauseCloudRecording();

// Resume
await recordingClient.resumeCloudRecording();
```

Paused is also a status of its own, `RecordingStatus.Paused`, alongside `RecordingStatus.Recording` and `RecordingStatus.Stopped`.